Gerber and drill files, a schematic PDF, a board picture and a parts list are the exports that one plugin's listing in the Claude marketplace on claude.com says Claude can produce from a KiCad design. A user preparing to order a circuit board could ask for any of these. The listing that makes this claim belongs to PCB Checker for KiCad.